"Can we tell the schools apart on Anthropic's side?" asks the product lead of a vocabulary-drill generator used by language schools. Its Claude calls go through Microsoft Foundry. The answer depends on one check: end-customer attribution on Foundry works only for deployments hosted on Anthropic.

If the deployment qualifies, the feature is user profiles. Each school is registered once and receives a `uprof_` ID, which lets a safety enforcement action apply to that school instead of the whole organization. Foundry has no `/v1/user_profiles` endpoints, so the team creates the profiles in a Claude API organization, using a Developer API key or a `workspace:developer` token, not an Admin API key.

Next, and before any ID is sent, it links the organization that holds its Foundry resource to that Claude API organization. Requests for a school then carry the `anthropic-user-profile-id` header.